The read-only attributes of `anthropic_beta_bedrock_agent`, the Anthropic Terraform provider resource for a Claude Managed Agents agent on Amazon Bedrock, describe its history and identity. `version` starts at 1 and increments when an update changes the agent, and `updated_at` records when that version was written. `created_at`, the time version 1 was created, and `created_by` are the same on every version. `resource_arn` is the ARN of the agent itself, not of an IAM role; it never changes and is null for an agent created without one. `archived_at` is null if the agent is not archived.